**Where a Claude Managed Agents self-hosted sandbox can run**

A self-hosted sandbox for Claude Managed Agents, the customer-controlled environment where an agent's tools execute, has two hosting options. The customer can run it on their own infrastructure. Alternatively, a managed provider can handle its compute and isolation, and Anthropic names Cloudflare, Daytona, Modal, and Vercel as examples of such providers. The feature was announced in public beta on May 19, 2026.